**How can I look up details about a Claude artifact for compliance without pulling its whole text?**

Call the Claude API compliance endpoint "Get artifact metadata": `GET /v1/compliance/apps/artifacts/{artifact_version_id}`. Each request covers one artifact version, identified by the version ID you place in the path, and the response describes that version while leaving out its content body. You get information such as the artifact's ID, type, title, the chat it belongs to, when the version was created, its size in bytes and an MD5 hash of its content. If you later decide you need the text itself, the sibling `/content` endpoint is the one that returns it.